**How many Haiku models are there right now, and what separates them on paper?**

Two Claude Haiku models are current, and both are Active.

Claude Haiku 5.5 uses the alias `claude-haiku-5-5`. It has a 1M-token context window and a max output of 128K tokens. Claude Haiku 4.5 uses the alias `claude-haiku-4-5`, with a 200K context window and a 64K max output. The newer Haiku therefore accepts five times the input and returns up to twice the output.

Their IDs differ in one more way. Claude Haiku 4.5 also has a dated full ID, `claude-haiku-4-5-20251001`, while Claude Haiku 5.5 has none. Adding a date to `claude-haiku-5-5` would produce a constructed ID, and incorrect IDs cause Claude API errors.